Dynamic content reaches an MCP (Model Context Protocol) prompt template as keyword arguments: the server takes what the client sent and calls the prompt function with those names and values. For that reason the names on both sides should match. If the Python prompt function on the server has a `doc_id` parameter, the client should include a `doc_id` key in `args`, the arguments dictionary of its `get_prompt` call.

```python
# Server
def format_document(doc_id: str):
    ...

# Client: args should contain the key "doc_id"
result = await self.session().get_prompt(prompt_name, args)
```